**How do I log a Claude response in Python so that reasoning, tool calls and the reply each get their own label?**

Walk `response.content` and match on each block's `type`. In the Claude API Python SDK, each block type keeps its data in a different field: `block.thinking`, `block.input` and `block.text`.

```python
for block in response.content:
    match block.type:
        case "thinking" if block.thinking:
            print(f"[thinking] {block.thinking}")
        case "tool_use":
            print(f"[tool_use] {block.input['id']}")
        case "text":
            print(f"[text] {block.text}")
```

The `if block.thinking` guard skips thinking blocks that carry no text, so you avoid empty log lines. To give those blocks something to print, request `thinking={"type": "adaptive", "display": "summarized"}`. The `'id'` key here belongs to a tool whose input schema has an `id` string, so substitute your own tool's field.